**I've built plenty of API integrations, and the agent/session split in Claude Managed Agents looks like extra ceremony. Why isn't the config just part of the session?**

Versioning is the reason. In Managed Agents (beta), an agent is a persisted, versioned config holding the model, system prompt, tools, MCP servers and skills. Every update that changes the agent creates a new version, and each version is immutable. A session, meaning one run of the agent, pins to a version at the time it is created.

Suppose you start a session and then edit the agent's system prompt. The edit produces a new version, and the session you started stays on the version it was created with. Keeping the agent as its own `/v1/agents` object gives those versions a lasting place to live across many sessions.